While writing a token verifier for an amateur-astronomy observation log, a developer reaches the line that decides which algorithms are allowed and wonders what to compare against. For Sign in with Claude (beta), the reference value is in the Claude Console: the **ID token signing algorithm** on the app's **Settings** tab. When verifying an ID token by hand, the code reads `alg`, the header value that names the signing algorithm, and checks that it equals that setting. Any other value is rejected. The observation log has never been switched, so its setting is ES256 and a header that says RS256 fails the check. The exception is an algorithm switch, which takes effect within 2 minutes. During that switch the verifier accepts both ES256 and RS256, because a token might use either.